**`mcp-publisher_${os}_${arch}.tar.gz`**

`mcp-publisher_${os}_${arch}.tar.gz` is the release archive of `mcp-publisher` that the example GitHub Actions workflows for the MCP Registry (in preview) download. It is fetched together with its Sigstore bundle, `$archive.sigstore.json`, which is used to verify it. `os` is the lowercased output of `uname -s`; `arch` is `uname -m` with `x86_64` mapped to `amd64` and `aarch64` to `arm64`. `MCP_PUBLISHER_VERSION` holds the pinned release tag.

```bash
os="$(uname -s | tr '[:upper:]' '[:lower:]')"
arch="$(uname -m | sed 's/x86_64/amd64/;s/aarch64/arm64/')"
archive="mcp-publisher_${os}_${arch}.tar.gz"
base_url="https://github.com/modelcontextprotocol/registry/releases/download/${MCP_PUBLISHER_VERSION}"
```